Workspace first, key second: that order matters when you want your own key with the Enterprise Frontier Safeguards beta on Claude Platform on AWS. The sample key policy needs the workspace's compartment ID, which is the reason for creating the workspace at the outset. Next, open AWS KMS in the region where the workspace lives and make the key there. The final step hands it to Anthropic through the Claude Console, where the registration happens under **Encryption keys**.